**There are two flavors of Claude Models on Google Cloud. Is the setup for offering EFS to customers the same on both?**

No, they follow different instructions. For Enterprise Frontier Safeguards (EFS) on customer traffic, which is in beta, Claude Models on Google Cloud (Google managed) has its own Google Cloud setup steps for platforms, and you use those instead of the other setup steps. Claude Models on Google Cloud (Anthropic managed) uses the steps titled "Setup on other platforms", which it shares with Claude Platform on AWS.

The remaining two platforms are separate again. The main setup steps are written for Claude Platform, and Amazon Bedrock has a dedicated guide for applying and setting up EFS.